The Android Join/Start Pattern is an example document in the Meeting SDK skill of the Zoom plugin, a partner-built Claude plugin kept in Anthropic's knowledge-work-plugins GitHub repository. Its file is `partner-built/zoom-plugin/skills/meeting-sdk/android/examples/join-start-pattern.md`. The document gives one numbered sequence for joining a Zoom meeting as an attendee from an Android app, a second sequence for starting a meeting as the host, and a short list of guardrails.